**Are the lists in a Claude Tag `match` object paired up by position?**

*With the entry below I meant GET for the first host and POST for the second.*

```json
{
  "match": {
    "hosts": ["a.example.com", "b.example.com"],
    "methods": ["GET", "POST"]
  },
  "action": {"type": "allow"}
}
```

Position plays no part. A domain entry in the Claude Tag API (beta, Claude Enterprise organizations only) matches a request that fits at least one item in every list: `hosts`, `ports`, `methods` and `path_patterns`. Your entry therefore matches `GET` and `POST` on both hosts. It must fit the defaulted lists too, which for a new allow entry are port `443` and every path. A request that misses any one list isn't matched. To tie a method to a host, add two entries, each with one host and one method.